On Friday evening, the agent that merges duplicate records in a public library's catalog stopped with an error. The developer saw it, assumed that usage had ended there, and went home. Monday's numbers say otherwise.

The explanation lies in how async tools work in Claude Managed Agents (beta). The agent makes its tool calls from short scripts that it writes, and those scripts can stay open after a model refusal or an error stops the agent. Open scripts can keep the session `running`, which is the status in which session runtime accrues. Runtime therefore goes on accruing for as long as the scripts work, and it can also accrue while the server has paused them. The developer's monitoring shouldn't read a stopped agent as the end of runtime. It should check whether the session is still `running`.